**Q: What did loan operations at MVB Bank look like before they brought in Claude?**

The work was manual. As Anthropic's case study on MVB Bank describes it, loan operations staff went through loan files by hand, pulled out the figures each process needed, and keyed those figures into the bank's systems. Accuracy was not optional: every figure had to be right, or the bank risked questions from regulators. MVB operates in a highly regulated industry where nearly every process requires extensive documentation that someone must read, check and record. The manual approach also had a staffing cost, since each hour of data entry was an hour an experienced banker wasn't spending on customers or harder problems.